**I have the Verification Portal open for our Enterprise Frontier Safeguards platform application on Amazon Bedrock. I figured I'd link a test Anthropic organization now and swap it later. Is that OK, and what else happens here?**

Don't plan on swapping. After an AWS account is linked to an Anthropic organization in the Verification Portal, you can't unlink it yourself. Pick the organization that will hold your user profiles, which identify each of your end customers to Anthropic.

The portal steps for the Enterprise Frontier Safeguards (EFS) platform program are:

1. Sign in to that Anthropic organization.
2. Link your AWS account and apply to be a platform.
3. Accept the EFS terms for customer use.

Anthropic then reviews the application.